Amazon Bedrock, when configured as the provider in Claude Desktop on third-party (3P), takes inference at `bedrock-runtime.<region>.amazonaws.com` and control plane requests for model discovery at `bedrock.<region>.amazonaws.com`. Setting `inferenceBedrockBaseUrl` replaces the inference host with that URL's host. In Claude Desktop 19.28495.1 or later, your own gateway's host in that setting replaces the model discovery host as well, except when devices use an Amazon Bedrock API key. AWS GovCloud regions (`us-gov-*`) use FIPS endpoints in place of the two standard hosts.